Porkbun, a plugin for Claude, works through the official Porkbun API. With it, an assistant can register and manage domains and handle DNS, DNSSEC and SSL. The plugin's scope also reaches email forwarding, the Porkbun marketplace, static hosting and webhooks. It is listed in the Claude marketplace as the official Porkbun MCP server.